**I'm writing a model router for the Claude API. Which model names should I flag as "careful with thinking history"?**

Flag the models with preserved thinking: Claude Fable 5.2, Claude Fable 5.1, Claude Mythos 5.2, Claude Mythos 5.1, Claude Opus 5.6, Claude Opus 5.5, Claude Sonnet 5.6, Claude Sonnet 5.5, and Claude Haiku 5.5.

When a request sends thinking blocks back to one of them, it gets a prefix check. A block's prefix is the `system` prompt, the `tools`, and every message that came before it. The check fails if that content changed after Claude produced the block, or if a thinking block between others was dropped or moved. These models run the check on the Claude API and on some cloud platforms.